**Server health, instructions and variables for MCP in Claude Code**

The display of MCP server health status got better on July 23, 2025, when Claude Code 1.0.58 updated the output of `claude mcp list`. Five days earlier, on July 18, release 1.0.52 had begun supporting a feature named MCP server instructions. Before either of those, on July 10, 2025, variables in an MCP server's configuration started to be expanded, a change delivered by Claude Code version 1.0.48.